Performance net of fees over four periods (quarter to date, year to date, 1yr and 3yr), compared with the assigned benchmark, is among the data gathered at the start of a portfolio review in Claude for Financial Advisors. The query to the household's connected portfolio platform also asks for each holding's quantity, market value, cost basis and unrealized gain/loss; accounts with market values and registrations (taxable, IRA, Roth, 401k, trust); cash balances and the assigned model/target allocation; and recent contributions, distributions and required minimum distribution (RMD) status. This pull is Step 1 of Anthropic's `portfolio-rebalance-review` skill.